During a code and permissions review, two places show which Claude offering a Google Cloud project relies on: the SDK client being constructed and the IAM roles being granted. Google's own roles for Vertex AI, or a client with `Vertex` in its name (`vertex` in Go), mean Vertex AI. Grants of `roles/claude.viewer`, `roles/claude.user` or `roles/claude.admin`, or a client whose name includes `GoogleCloud` (`googlecloud` in Go), mean the Anthropic-operated service, Claude Models on Google Cloud (Anthropic managed).